Month-end close at an accounting firm now runs through an agent that reconciles ledgers for half an hour at a time. The developer behind it treats each run as fire-and-forget: start the job, wait, and hope nobody needs anything. Accountants keep asking whether they can check progress, add an instruction or call the whole thing off.

Claude Managed Agents on Claude Platform covers these needs in a session with async tools, a beta feature used with the beta header `managed-agents-2026-04-01`. While the agent's scripts and tool calls are open, the client can:

- send a message with a `user.message` event
- ask the agent for a report
- end work early, for example with a `user.interrupt` event
- reconnect and answer the calls that still wait on it

The starting point is a session plus a client that answers the session's tool calls.